`test_message_delta_fields_are_all_accumulated` and the `TRACKS_TOOL_INPUT` exhaustiveness test are tripwire tests in anthropics/anthropic-sdk-python, Anthropic's Python SDK. They fail when codegen adds something that the streaming accumulator misses. The repository's CLAUDE.md asks contributors to keep both the beta and the stable versions passing, and to add a tripwire for any new hand-written list.